**Getting every file of a multi-file site**

A web designer, Lucía, wants a local copy of a small site that a colleague made in Cowork. The version she needs consists of several files, and she would like them bundled together.

In Anthropic's Compliance API, such a site is an Artifact, and one version of it is downloaded through Download Code Artifact Version Content:

```
GET /v1/compliance/apps/code/artifacts/{artifact_id}/versions/{version_id}
```

With `multi_file_format=zip`, a version that has more than one file comes back as a ZIP archive of its files, so Lucía can save the response body and unpack it.

The behavior has an exception. It does not apply to a Claude Doc or a Claude Sheet, meaning an Artifact whose `artifact_type` is `claude_docs` or `claude_sheets`. A script that unzips downloads should check `artifact_type` first and should not expect an archive for those two kinds.